**Q: I've been reading through the algorithmic-art skill's folder. It looks like `templates/viewer.html` is mandatory and Claude isn't supposed to write the page from scratch. Is that correct?**

That's correct. In the algorithmic-art skill, part of Anthropic's anthropics/skills repository on GitHub, `templates/viewer.html` is labeled the "REQUIRED STARTING POINT for all HTML artifacts". An HTML artifact here is the single interactive page that holds the generative art and its controls. The template is the foundation for that page, since it contains the exact structure and the Anthropic branding that each artifact needs. It also has extensive comments that mark exactly what to keep versus what to replace, so Claude can tell the fixed parts from the parts it customizes for each artwork.